**Is `MessageAccumulator` a Java-only thing?**

*I saw `MessageAccumulator` in our Java code that talks to Claude. I'm on the PHP side and figured I'd need to write my own event merger.*

You don't need to write one. `MessageAccumulator` is the message-accumulation helper in both the Anthropic Java SDK and the Anthropic PHP SDK. It collects the events of a Messages API stream into the complete `Message`.

The streaming calls are named differently, though. Java uses `.createStreaming()`, and the accumulated result is identical to what `client.messages().create()` returns. PHP uses `->createStream()`, and its accumulated result matches `$client->messages->create()`. Code that already consumes the non-streaming response can work with the accumulated `Message` in either language.